"We're on Amazon's cloud, so I'll switch on the one with Amazon's initials," says a new hire working on a camping-gear shop's product-description writer. The shop reaches Claude through Amazon Bedrock, and that guess would add the wrong client.

The Anthropic Rust SDK, currently in beta, splits AWS access across two Cargo features. The `bedrock` feature supplies both Amazon Bedrock clients: `bedrock-mantle` through the `bedrock_mantle` module and `bedrock-runtime` through the `bedrock` module. The `aws` feature is separate. It supplies the client for Claude Platform on AWS, in the `aws` module. All of these modules are imported from `anthropic::platforms`.

For the shop's Bedrock setup, the command is:

```bash
cargo add anthropic --features bedrock
```

A project on Claude Platform on AWS would run `cargo add anthropic --features aws` instead.